**Fill in and Type it instead on the secure sign-in form**

**Fill in** and **Type it instead** are the two choices on the secure sign-in form when Claude has found a one-time code in a connected app, a feature that an admin turns on in Claude Desktop on third-party (3P) version 20.10192.0 or later. The form names where the code came from. **Fill in** uses that code, and **Type it instead** is the alternative. Claude offers no code in scheduled runs, on bank and payment service sites that Claude Desktop recognizes, or on the sign-in pages of Google, Apple, Microsoft, Okta, Auth0, and GitHub.